A community theater keeps its scripts and call sheets as Word files. Claude mostly creates fresh call sheets or swaps a rehearsal time, but occasionally the director wants line changes shown as marked-up revisions. The long explanation of revision markup currently sits in front of every request.

The conditional details pattern for Agent Skills solves this. Basics stay in `SKILL.md`, the main instruction file, and advanced material moves to linked files. Anthropic's DOCX example reads:

```markdown
# DOCX Processing

## Creating documents

Use docx-js for new documents. See [DOCX-JS.md](DOCX-JS.md).

## Editing documents

For simple edits, modify the XML directly.

**For tracked changes**: See [REDLINING.md](REDLINING.md)
**For OOXML details**: See [OOXML.md](OOXML.md)
```

A new call sheet is built with docx-js, and a changed time is a direct XML edit. Claude opens `REDLINING.md` or `OOXML.md` only when the user needs those features, as with the director's tracked line changes.